`gateway.config.tunnel_domain` sets the tunnel's domain in the Anthropic Helm chart for MCP tunnels (version 2.1.0, research preview on Claude Platform). It is required when `setup.enabled` is false, the manual provisioning mode. When `setup.enabled` is true, the chart injects the domain from the Secret as a `-tunnel-domain` flag instead. The placeholder below is replaced with the domain from the tunnel's detail page in the Claude Console.

```yaml
setup:
  enabled: false

gateway:
  config:
    tunnel_domain: YOUR_TUNNEL_DOMAIN_HERE
```